**Wrapping the MCP tunnels setup binary in a script. Can I pass one shared set of flags to both subcommands?**

Only partly, because their flag lists differ. `setup init` takes five: `--api-url`, `--tunnel-id`, `--output`, `--cert-duration` and `--token-version`. `setup renew-cert` takes three: `--output`, `--cert-duration` and `--renew-before`. The overlap is `--output`, the destination (`dir:/path` or `k8s-secret:NAME`), and `--cert-duration`, the server certificate's validity period, which defaults to `2160h`. Your script can share those two. Keep `--api-url`, `--tunnel-id` and `--token-version` on the `init` path, and keep `--renew-before`, which skips renewal while more than the given duration remains, on the `renew-cert` path. MCP tunnels on Claude Platform are in research preview.